Pasting a link into Claude Code and asking Claude to read the page gets a clinic's front-end developer nowhere, and he wonders which admin toggle he is missing. There isn't one. His Claude Enterprise organization has applied the HIPAA configuration, which brings Claude Code (local mode) and Cowork (local mode), the sessions that run on a member's own computer, under its Business Associate Agreement with Anthropic.

While that configuration is applied, web fetch, where Claude retrieves a URL, is not available, and no setting turns it on. The same is true of computer use (Claude controlling the screen), screenshot capture into Cowork, developer mode in Claude Desktop, and the built-in browser in Cowork and the Code tab. One thing still helps with his work: the Preview pane in the Code tab of Claude Desktop continues to open local development servers, so he can view the app he is running locally.